**Q: Agent SDK and Claude Code: treated the same for the API credits in a Team plan?**

They're treated differently. The monthly API credits included with Claude Max, Ultra, and Team plans cover the Claude Agent SDK, so an agent that you build with it in the linked Claude Console organization draws on those credits. Claude Code isn't covered, and neither is extra usage in the Claude apps. Claiming the credits also has no effect on your plan's usage limits in Claude or Claude Code, which stay exactly as they were.

If an organization holds only these included credits and you start a Claude Code session against it, Claude Code displays:

```text
Credit balance too low · Add funds: https://platform.claude.com/spending/billing
```